A product manager at a small software firm keeps hearing that agents beat chatbots, but every demo she sees changes the prompt, the task and the setup at once, so she cannot tell what caused the improvement. The guided demo in Anthropic's agent-sdk-workshop repository (`01-guided-demo`) isolates the variable for her. It runs the same Claude Agent SDK agent, written in Python, four times on one job: briefing her on a fictional company before a meeting. Between runs she flips a single switch. At Stage 0 the agent, running `claude-sonnet-4-6` with no tools, guesses. By Stage 3 it searches data sources, hands fact-checking to a sub-agent (a separate helper agent) and remembers her preferences from last time. Each run starts from the repo root:

```bash
./workshop demo
```